**Claude Code Action runs on Anthropic's servers, doesn't it?**

It doesn't. Claude Code Action executes entirely on your own GitHub runner, meaning the machine that carries out your GitHub workflow. The README of anthropics/claude-code-action lists this under the heading "Runs on Your Infrastructure". There is one qualification to keep in mind: Anthropic API calls go to your chosen provider. The action supports the Anthropic direct API, Amazon Bedrock, Google Vertex AI, and Microsoft Foundry, so the action's execution stays on your runner while those API calls travel to whichever provider you have picked.